`agents.create()` and `ant apply` are two routes to defining an agent in Claude Managed Agents. The first is an SDK call made from code. The second is an `ant` CLI command that syncs a definition kept in a file. Programmatic provisioning is the case for `agents.create()`, while files with `ant apply` are preferred for any agent that a human maintains. The SDK call should still stay out of per-request or per-cron-tick code, and the agent ID should be persisted.